**The three fates of a tool call**

Each toolset attached to an agent has a permission policy, the rule that settles whether a call to one of its tools proceeds. In the beta of Claude Managed Agents on Amazon Bedrock, a toolset whose `default_config` field sets no policy is assigned one, and the assignments differ from those on the Claude API.

The agent toolset (the built-in tools) and MCP toolsets receive `auto`. A call under `auto` ends in one of three ways: it runs with no approval from you, it waits for your approval, or it is denied. Where `auto` isn't available, these toolsets receive `always_ask` and every call waits. The memory toolset is treated separately and receives `always_allow`, so memories are written and deleted without anyone approving.

To evaluate a call under `auto`, the service can make extra model requests. The Charges section of AWS's guide to Claude Managed Agents says how AWS charges for them. The policy of an MCP toolset also extends to tools that its AgentCore Gateway adds afterward, so under `auto` those newcomers can run unapproved.

A waiting call holds up the session, and no clock ends the pause. The session waits until the client responds to the confirmation request or interrupts it. On AgentCore Runtime, the wait can last longer than the session's container and the files stored there.

A developer therefore has to plan for two opposite outcomes: calls that go ahead unseen and calls that stop the session. The second tends to be overlooked in clients written for the Claude API, where the agent toolset's calls don't wait by default and the code might never have needed to handle a confirmation.